Each `content_block_start` event in a Claude API stream includes a `content_block` object, and its `type` says what kind of content is beginning. A TypeScript SDK handler switches on `event.content_block.type`: `"thinking"` signals the start of a thinking block and `"text"` signals the start of answer text. This loop logs a label for each, with `stream` returned by `client.messages.stream(...)`:

```typescript
for await (const event of stream) {
  if (event.type === "content_block_start") {
    switch (event.content_block.type) {
      case "thinking":
        console.log("\n[Thinking...]");
        break;
      case "text":
        console.log("\n[Response:]");
        break;
    }
  }
}
```